Sent progress reminders become a fixed part of a Claude Fable 5.2 conversation history. Each one is a turn-scoped system message (`clear_at: "next_user_message"`, beta, `mid-conversation-system-clear-at-2026-08-21` header) that a harness appended after tool results to ask for a status update. On every subsequent request, the harness sends it again in `messages`, unchanged. Deleting a reminder or changing its wording counts as editing an earlier turn, and such an edit invalidates the thinking blocks that come after it.